**16,000 characters and three image extensions**

Past 16,000 characters, Claude 4 and later models are told that a file's text view is truncated, so a first read of a long memory file can be followed by ranged reads such as this one:

```json
{"command": "view", "path": "/memories/notes.txt", "view_range": [200, -1]}
```

They are also told that `.png`, `.jpg` and `.jpeg` files can be displayed, so image paths may reach your handler too. Both expectations come from Claude's tool description for the `view` command of the Claude API memory tool.